A forecast built only on the price gap between two Haiku models would have overstated the saving in Anthropic's Claude Managed Agents test. Token prices dropped by as much as 90% from Claude Haiku 4.5 to Claude Haiku 5.5, yet the token cost of the 79 tasks, run October 7, 2026, dropped about 75%. The shortfall traces to the roughly 5% of Claude Haiku 5.5 requests with prompts above 100,000 tokens, which carried 73% of its cost. Those requests fall under long context pricing, which charges higher prices.